Directory sync (SCIM) in Claude for Government gained two notices in release 2026.11.24.1. The first was email to tenant administrators, sent when directory sync changes the address of a tenant administrator or Primary Owner, or turns a tenant administrator's account off or on. The second was a **Needs replacing** mark on the **Identity and access** page, shown for SCIM tokens whose creator is no longer an active tenant administrator.